# Errata for an onboarding slide deck on Claude Managed Agents

A team's internal slides about Claude Managed Agents (beta) contained four errors. In the corrections, a self-hosted sandbox means an environment where your own worker program runs the agent's bash and file tool calls, and a cloud environment means one where Anthropic runs the sandbox.

**Slide 3 said:** "Anthropic runs the service on both AWS offerings."
**Corrected:** That holds for Claude Platform on AWS. Through Amazon Bedrock, the operator is AWS, the built-in tools execute in your AWS account or on your own machine, and AWS's documentation is what you follow to set it up.

**Slide 6 said:** "Self-hosting means redoing skills and MCP servers."
**Corrected:** Skills and MCP servers survive the move from a cloud environment, along with the agent definition. Memory stores survive it as well, except on Claude Platform on AWS and Claude Models on Google Cloud (Anthropic managed), where they don't carry over.

**Slide 7 said:** "Since skills carry over, everything skill-related keeps working."
**Corrected:** Repository skill discovery is a cloud environment feature and stops at the switch, even though your skills carry over. Environment variable credentials in vaults stop too. An agent that depends on either one loses it in a self-hosted sandbox.

**Slide 9 said:** "Session isolation and outbound network limits come with the service."
**Corrected:** In a self-hosted sandbox they come from you. As operator of the worker hosts, you separate sessions from each other and you control network egress.